Volunteers at a food bank sign up for shifts through an assistant, and the coordinator's Model Context Protocol (MCP) server asks the same question three times to collect up to three days. She wants one prompt with checkboxes.

`UntitledMultiSelectEnumSchema`, from the meta-schema proposed by MCP SEP-1330 (created 2025-08-11), describes several choices from plain values. It requires `type`, fixed to `"array"`, and `items`, which holds the options. It optionally allows `title`, `description`, `minItems` and `maxItems`. The last two set the fewest and most items to choose, and both are numbers with a minimum of 0.

```json
{
  "type": "array",
  "title": "Shift days",
  "minItems": 1,
  "maxItems": 3,
  "items": { "type": "string", "enum": ["Mon", "Wed", "Fri", "Sat"] }
}
```

With `additionalProperties: false` set, the definition accepts no other keys. Since SEP-1330 is Final and kept as a historical record, she confirms the shape in the current MCP specification.